**Scopes for `search_meetings` and `get_meeting_assets`**

`search_meetings` and `get_meeting_assets`, the two meeting tools on the Zoom MCP server, each depend on one Zoom scope. The troubleshooting advice in the zoom-mcp skill of the partner-built Zoom plugin for Claude is to add the matching scope when a call fails with a missing-scope error. For `search_meetings` the scope to add is `meeting:read:search`, and for `get_meeting_assets` it is `meeting:read:assets`.